Peer adoption of Claude Cowork after the technical setup depends on people inside each department who lead it. For that reason, an enterprise planning its rollout picks 2–3 people from every department and includes them in the pilot group. These members of the rollout team are called internal champions, and identifying them belongs to the planning work at the start.